Customers of a no-code chatbot builder name their own actions. One picks a name that matches an Anthropic-defined server tool already in the conversation, and the next request fails with a 400 error whose `error.details.error_code` is `tool_name_conflict`.

The code comes from Claude Platform's Messages API feature for defining tools in a message. There, a `role: "system"` message holds a `tool_addition` block with a full `tool_definition`. A new definition may replace an earlier one of the same name, but not when the name belongs to a different type of tool. Here a custom tool collided with a server tool, so the builder should give the customer's action another name.

Upgrading the server tool wouldn't have raised the error, because a newer version of the same tool doesn't count as a different type. The feature is in beta, with the `inline-tools-2026-09-15` header, on supported models such as `claude-opus-5-6`.